A team building a veterinary appointment system has finished testing account creation through its Claude connector and wants it on for customers. In the Claude Console, the OAuth app used by the live server still has the status **Testing**.

Anthropic reviews a connector before turning on sign-up from your connector, the beta feature that shows a **Continue with Claude** dialog box. The review is usually requested when the app is **Active**, **Who can link** reads **Any Claude user**, and no other review is open. A connector request made earlier counts as an open review.

Since this app is in **Testing**, the team publishes it for review first. An app limited to the team's own organization has to be opened to other people. The team continues with the connector request once the status and the **Who can link** value both read as required.